**Q: Is CData Connect AI something I can find in the Claude marketplace, or do I have to get it somewhere else?**

CData Connect AI has its own listing in the Claude marketplace, at claude.com/marketplace/plugins/cdata-connect-ai. The tagline on that page reads "Managed MCP platform for 350 sources", where MCP stands for Model Context Protocol and the sources are enterprise data systems such as Salesforce, Snowflake and NetSuite. An "Add to Claude" option appears on the listing and opens in a new tab. Beneath it, the page describes the platform and names the twelve tools that CData Connect AI offers, including `queryData` and `execData`.